`--sandbox` and `--no-sandbox` were flags of `claude remote-control` until Claude Code 2.1.300 removed them. Neither flag had any effect. Passing either one now makes the command exit with an error, so these invocations fail:

```bash
claude remote-control --sandbox
claude remote-control --no-sandbox
```

The supported way to sandbox sessions is to set `sandbox.enabled` in settings.